**Q: Our company template puts action items on top and uses its own table layout. How much of the Claude API cost-optimization report format can I bend?**

Two things are fixed: the section order and the shortlist table's columns. Everything else is flexible. The order runs:

1. Scope, quality bar, baseline, platform, pages fetched with dates
2. Token profile
3. Ranked shortlist
4. Proposed changes
5. Levers skipped
6. Next step or approvals needed

The columns are `Lever | Type (free win / tradeoff) | Savings ceiling | Data source (measured / usage logs / code estimate)`.

The next step therefore goes last. That final section holds a measurement budget ask, an eval prerequisite, or "no changes recommended".